**One file in our repo has `model: :"claude-opus-5-6"` and another has a long constant. Is one of them wrong? Same doubt about `role: :user`.**

Both files are correct. The Anthropic Ruby SDK takes the `model` argument as a constant, such as `Anthropic::Model::CLAUDE_OPUS_5_6`, or as a symbol, such as `:"claude-opus-5-6"`. A message's `role` is flexible too: the string `"user"` and the symbol `:user` both work.

```ruby
anthropic = Anthropic::Client.new

anthropic.messages.create(
  max_tokens: 1024,
  messages: [{role: "user", content: "Hello, Claude"}],
  model: Anthropic::Model::CLAUDE_OPUS_5_6
)

anthropic.messages.create(
  max_tokens: 1024,
  messages: [{role: :user, content: "Hello, Claude"}],
  model: :"claude-opus-5-6"
)
```

The first call uses the constant with a string role, and the second uses symbols for both.